A consultancy is building a setup tool that configures Claude's network rules in Slack for each customer's organization. The script was tested against one organization, and the developer plans to run it unchanged for every customer.

The tool should expect some organizations where the step isn't possible. It uses the Claude Tag API, which is in beta and limited to Claude Enterprise organizations. The rules are domain entries, which sit in a Claude Tag Bundle and allow or block Claude's requests to the hosts that they name. Certain organizations can neither add nor update these entries. They are called organizations with restricted changes, and those that store data outside the US are among them.

In the Python SDK, the operations concerned are `create` and `update` under `client.beta.organization.claude_tag.bundles.domains`. The developer should find out whether a customer falls in this group before depending on either call.